# Worked example: an inline table in the run1-toml port

This example follows one value, a TOML inline table, through the rules in examples/run1-toml/RULEBOOK.md, the rulebook in anthropics/code-migration-kit-with-claude-code for porting toml 0.10.2 from Python to TypeScript.

**Representation.** A Python dict maps to `Record<string, TomlValue>` held as a plain object, and None in data becomes null, never undefined.

**Being a table.** Amendment A2 defines isTable() positively and exports it from decoder.ts:

```ts
Object.getPrototypeOf(v) === Object.prototype || null
```

A value counts as a table when its prototype is Object.prototype or null.

**Being inline.** Python marks these values with the InlineTableDict sentinel in decoder.py, built by dynamic multiple inheritance that TypeScript cannot express. The value must pass isTable() and remain a plain object, so amendment A1 chose a Symbol brand over a class. The brand is set on the object, and `isInlineTable()` checks for it:

```ts
const INLINE_TABLE = Symbol('toml.inline_table')
```

**Dispatch.** Where Python keys a dispatch dict by type, the port uses a Map keyed by `_py_type` tags ('str','bool','int','float','list') plus constructor refs for classes, with `_py_type` shared from tz.ts. Python isinstance chains become typeof or instanceof narrowing in the same order.

**Output.** If the table holds a null, the encoder emits it and never skips it. In dump_value that null renders as "null" where Python prints "None", a difference A2 accepts and normalizes in parity checks against Python. Should the encoder raise, ValueError becomes Error and TypeError stays TypeError, with messages byte-identical to Python's because they belong to the parity surface.